After a downgrade from Claude Fable 5.1, the older model's turn can look harmless: it shows a model drop and nothing more. If the harness also left a fallback banner in `system`, or re-rendered the prompt or tool list according to the last model that answered, the break waits for the next Claude Fable 5.1 turn. There, thinking blocks created under the previous text fail the Claude API's prefix check, which tests that earlier content is unchanged. The pattern is `system_rerendered`, `tool_set_changed` or `tool_schema_changed`.